A Cowork project folder can be missing from a task for several reasons: it sits on a network drive (or, on a Mac, any other disk), it is reached through a symbolic link, it fails to answer within a second or two, or it arrived with an import or from an older Claude Desktop version and hasn't been added again. These exclusions affect tasks on the computer started from **New** with the project selected, where the organization deploys Claude Desktop with its own model provider. Other local folders and the project's files remain usable. Claude is told about the gaps, except when a command like `/compact` is the opening message.